Amara is building a command-line tool in Go with `show`, `edit` and `drop` subcommands for the outside storage records in her publisher's Anthropic organization. She assigned all three results to one variable, and `drop` won't compile.

The beta service `client.Beta.Organization.ExternalStorage` in the Anthropic Go SDK explains it. `Get` (GET), `Update` (POST) and `Delete` (DELETE) all call /v1/organizations/external_storage/{external_storage_id}, and each takes the context, an `externalStorageID` string and its own params struct. Their results differ: `Get` and `Update` return `*anthropic.BetaExternalStorage`, while `Delete` returns `*anthropic.BetaDeletedExternalStorage`.

```go
var body anthropic.BetaOrganizationExternalStorageDeleteParams
var gone *anthropic.BetaDeletedExternalStorage
gone, err = client.Beta.Organization.ExternalStorage.Delete(ctx, externalStorageID, body)
```

With `client` as the SDK client, `ctx` as a `context.Context` and `err` as an `error`, `drop` gets its own variable. `show` passes `anthropic.BetaOrganizationExternalStorageGetParams`, and `edit` passes `anthropic.BetaOrganizationExternalStorageUpdateParams`.